**Reporting the outcome of a tool that's no longer offered**

Say a migration tool was introduced halfway through a session, Claude called it, and your application replied with `status: "running"`. You then withdrew the tool so that no second migration could start. When the job finishes, send its late result for the original call as planned: the Claude Messages API accepts it. Async tools support both steps of this mid-conversation tool change, defining the custom tool with a `tool_addition` block and withdrawing it with a `tool_removal` block.